**Got a direct link to wherever CMEK keys are managed in the Claude Console?**

Use `https://platform.claude.com/data-controls/retention#encryption-keys`. It opens **Encryption keys** on the Data retention page, which is where Claude Platform organizations add and verify customer-managed encryption keys (CMEK), including keys held in Azure Key Vault.

The page has a dropdown menu at the top. If you land there and **Encryption keys** isn't showing, select **Organization** in that dropdown. You need to be an Organization Admin, and CMEK has to be turned on for your organization. This location is for Claude Platform only. Claude Enterprise handles its key on the **Data and privacy** page under **Organization settings** in claude.ai.